**Configuration deleted by Claude Tag channel removal**

Channel removal in the Claude Tag API (beta, Claude Enterprise organizations only) deletes a Slack channel's stored settings and its Bundle attachments, the links between the channel and its Bundles. The Bundles and their contents are not deleted. Removal also reaches configuration that the API doesn't show, such as the channel's own lists of plugins, skills, and channel managers.